**I'm running a lunch-and-learn on multi-model agent design with Claude. Has Anthropic recorded anything I could screen for the team?**

Screen the webinar "Building on the Claude Platform", at anthropic.com/webinars/building-on-the-claude-platform-claude-fable-5-and-model-orchestration-patterns. It walks through two multimodel patterns, the advisor and the orchestrator, which are the two shapes in which Anthropic measured adding a second Claude model to a workload. One orchestrator setup Anthropic tested had Claude Opus 5.5 directing Claude Haiku 5.5 subagents.

For the discussion afterward, note that multimodel architectures are a tradeoff: they exchange cost for intelligence. They are also narrower levers than prompt caching, which was usually the largest lever in Anthropic's measurements.